**Q: I'm auditing old tool instructions before moving to Claude Opus 4.6. What do I rewrite, what do I delete?**

Rewrite the blanket defaults. "Default to using [tool]" becomes a targeted instruction:

```text
Use [tool] when it would enhance your understanding of the problem.
```

Delete the over-prompting, such as "If in doubt, use [tool]." Tools that undertriggered on previous models, meaning they were called too rarely, are likely to trigger appropriately on Claude Opus 4.6. Lines like that one now cause overtriggering, where the tool is called more than the task warrants.

If the model stays overly aggressive after both edits, the fallback is a lower `effort` setting.